After an afternoon spent examining a matter her organization was asked to review, an analyst at an education startup has a tentative verdict. She is thinking of submitting it now and revising it tomorrow once her director has weighed in.

That plan will not work with the beta Compliance API on the Claude platform. The endpoint that sends a conclusion on a review case is Respond to Review Case:

```
POST /v1/compliance/review/cases/{case_id}/respond
```

A response closes the case, and a closed case can't be reopened. Her tentative verdict would therefore end the case the moment she sent it, with no way to open it again the next day. The workable order is to talk with her director first, settle on the conclusion, and then make the `POST` request with the case's ID in place of `{case_id}`.